A junior associate inherits a distribution agreement with five later documents in no obvious sequence. A later amendment can replace an earlier one, so reading them out of order could point her to the wrong wording.

The amendment-history skill in the commercial-legal plugin of Anthropic's claude-for-legal repository sets ordering rules for this. Chronological order must always be established before any content is read. Execution dates from metadata come first when they are available. Without them, Claude looks for dates in each document's header or recitals, the opening statements that often read "This Amendment, dated as of...". Amendments also often name the agreement they modify, as in "this Amendment to the Master Services Agreement dated [X]", and the skill uses those references to confirm the chain.